Raising or lowering effort at one point in a Claude conversation is done with a system message whose `output_config` sets `effort`. Sending the header is the only access requirement on Vertex AI and the Claude API. It works with Claude Fable 5.2 and 5.1, Mythos 5.2 and 5.1, Opus 5.6, 5.5 and 5, Sonnet 5.6, plus Sonnet 5.5 and Haiku 5.5 with thinking on, although Claude Platform on AWS leaves out both Mythos models. The feature is per-message `effort`, and its beta is `mid-conversation-output-config-2026-07-01`.